**Q: What does monday.com mean when it says agent capability needs matching infrastructure?**

This is one of five lessons from monday.com's agent-first rebuild, as reported in Anthropic's August 20, 2026 article, and it has two parts. The first concerns grounding: monday.com's team found that agents perform at a different level when they are grounded in live project data, team history, and structured workflows. The second concerns scale: at enterprise scale, the team says, the backend has to hold. monday.com acted on this by investing in monday DB alongside its agent layer, so that the data infrastructure could support agents operating across an organization.